Ines ships a Claude Code plugin that has to install its own Node.js packages. Running `npm install` at every session start wastes time, yet skipping it leaves users on stale packages after a release.

A `SessionStart` command hook in `hooks/hooks.json` solves both. It installs `node_modules` into `${CLAUDE_PLUGIN_DATA}`, the plugin directory that survives updates, on first run and again after an update changes `package.json`:

```json
{
  "hooks": {
    "SessionStart": [
      {
        "hooks": [
          {
            "type": "command",
            "command": "diff -q \"${CLAUDE_PLUGIN_ROOT}/package.json\" \"${CLAUDE_PLUGIN_DATA}/package.json\" >/dev/null 2>&1 || (cd \"${CLAUDE_PLUGIN_DATA}\" && cp \"${CLAUDE_PLUGIN_ROOT}/package.json\" . && npm install) || rm -f \"${CLAUDE_PLUGIN_DATA}/package.json\""
          }
        ]
      }
    ]
  }
}
```

The command compares the `package.json` in the install directory, `${CLAUDE_PLUGIN_ROOT}`, with the copy in the data directory. If they differ or the copy is missing, it copies the file and installs. If that fails, it deletes the copy.